**Our Claude Desktop users sign in to Microsoft Foundry with their Entra accounts right in the app. Can Claude Code in the terminal do the same?**

Yes, from Claude Code 2.1.345. This is in-app Entra ID sign-in, and on the Enterprise Admin Console's **Connection** page it appears as **Foundry** with **Interactive sign-in**. Claude Code uses the same fields on that page as Claude Desktop. On versions before 2.1.345, each developer needs their own Azure credentials instead, or a Microsoft Foundry key if **Azure AI Foundry base URL** is empty. One exception applies even on new versions: if **Entra ID sign-in flow** is `broker`, Claude Code signs developers in only after you allow browser sign-in in place of the broker.